**`@anthropic-ai/sdk` requirement in AWS SDK package 0.9.0 (TypeScript)**

`@anthropic-ai/sdk` received a version floor in release 0.9.0 of the AWS SDK package in Anthropic's TypeScript SDK repository (`packages/aws-sdk` in `anthropic-sdk-typescript`). Released on 2026-10-20, version 0.9.0 began requiring `@anthropic-ai/sdk` 0.136.0 or later. A version of `@anthropic-ai/sdk` below 0.136.0 does not meet that requirement.